**Q: Telemetry events from the agents-md mod in Claude Code: names and timing?**

The mod, which loads `AGENTS.md` as project instructions, sends three events through `$.telemetry.log`:

- `agents_md_mode` goes out once per fresh load, at `session.start`. Its properties are `mode` and `is_interactive`, where `mode` is `claude-md`, `claude-md-or-agents-md`, `claude-md-and-agents-md` or `managed-only`.
- `agents_md_load` goes out at the first context of a load, and only under `claude-md-or-agents-md` and `claude-md-and-agents-md`, the two modes that load `AGENTS.md`.
- `agents_md_nested` goes out when a Read attached nested files, meaning `AGENTS.md` files from subdirectories. Its properties are `mode` and `file_count`.